An administrator whose Owner delivers Claude Code keys from claude.ai might expect local Cowork tasks in Claude Desktop to follow them. They don't, because server-managed settings are never passed to a Cowork task. Cowork (local mode) runs Claude Code on the member's macOS or Windows computer and picks up only the managed settings stored there, either in `managed-settings.json` or in a Claude Code policy pushed by device management. Keep one of those on each machine alongside any server-delivered copy. Two exceptions apply: Claude Desktop, not the task, reads `cleanupPeriodDays`, and the Claude Desktop policy key `requireCoworkFullVmSandbox` set to `true` hides the computer's settings from tasks.